**What should I try first with Claude for HR, and how should I word the request?**

Pick a task you've done several times, so you know what a good result looks like. A new hire's first-week plan fits. In your HR project, which holds your templates and notes, cover the audience and form, the sources, and the gaps:

```text
Draft the first-week plan for our new Senior Data Engineer, starting in London. Make it a doc the hiring manager can edit.

Use our onboarding template, the hiring manager's notes, and the London leave addendum, and cite the files you used.

List your assumptions at the end. Flag anything missing or unconfirmed instead of filling it in.
```

The plan opens beside the chat as a doc you can edit.